A spreadsheet analytics product lets Claude run code over uploaded sales data, and each retailer pays for its own Claude usage. Plain question-and-answer requests succeed. The ones that use billable code execution features fail with 400 `invalid_request_error` and no error code.

The retailers pay through linked billing, a beta Claude Platform OAuth feature that bills requests to a customer's Claude organization. The Claude API refuses a request that both bills a customer and uses billable code execution features.

The developer should send those requests as the app's operator service account, the service account that operates the OAuth app, billed to the developer's own organization. One condition applies: if Anthropic has limited that organization to billing customers, it can't pay for requests itself, so this fix isn't open to it.